**Q: I'm reviewing a DCF workbook built with Anthropic's dcf-model skill. My understanding is that the 1pt lines divide sub-sections and the thinnest lines wrap the data tables. Have I got that right?**

Yes. The dcf-model skill in Anthropic's financial-services repository, which directs Claude in building discounted cash flow models in Excel, places medium 1pt borders between sub-sections: Company Details vs Historical Performance, and Growth Assumptions vs EBIT Margin vs FCF Parameters (FCF meaning free cash flow). Thin 0.5pt borders go around data tables, and the skill names two kinds: the scenario assumption tables (Bear | Base | Bull | Selected) and the matrix of historical vs projected financials. Cells within those tables carry no individual borders.